# Troubleshooting Repurposed Copy in Claude.ai

You asked Claude in Claude.ai to turn an article into posts, emails and slides, and the drafts miss the mark. Each symptom below has a follow-up prompt to send in the same conversation.

## The copy is pitched at the wrong reader

**Fix:** Say who the audience is and what those readers want. Claude adjusts tone and complexity for technical, professional or general audiences, and you do not have to list each edit yourself.

```
This carousel copy feels too technical for my audience. Rewrite it for everyday users who want main takeaways, not intricate details.
```

## The copy doesn't sound like your brand

**Fix:** Upload 2-3 pieces that represent your style. Emails that performed well in the past are a good choice. Claude picks up the voice from those samples and mirrors their tone, their structure and their phrasing patterns.

```
I'm uploading three emails from last quarter that performed well. Compare my draft to these and revise to match our actual voice.
```

## The copy is flat, and you aren't sure how bold to be

**Fix:** Ask for several strategic variations of the same piece. Claude writes versions that are distinct from one another, ranging from consensus-building to thought-provoking, so that you can test different approaches and keep the one that serves your goals.

```
This thread needs to be more thought-provoking. Give me three versions: safe, debatable, and contrarian.
```

## Telling the three apart

A mismatch in difficulty level calls for an audience description. A mismatch in voice calls for uploaded examples. Uncertainty about the angle calls for variations to compare.